**Q: With Cowork and chat merged into one Claude, how do I tell it whether I want the big-project features or the visual ones? Do I pick somewhere first?**

You don't have to choose where the task goes. Anthropic said in its September 16, 2026 announcement that Claude can now figure out what a task needs. As a result, the capabilities of Claude Cowork, originally a separate place for bigger work, and Claude Design, originally built for visual work, are available from any conversation in the unified Claude experience. Those capabilities come with the context, skills, and connectors you already have. Anthropic explained that it made the change because users found it frustrating to decide where a task belonged.